The path in front of `only when the call's tool is a custom tool that the request defines`, such as `messages.2.content.0`, locates a call's running result in a Claude Messages API request. That result can be an old one, so the 400 error can hit a request that sends no new result at all. A running result needs its tool defined as a custom tool for as long as it stays in `messages`, including after the call has ended. Deleting just the call's late result leaves the error in place.